A `match` block limited to `audience` and `claims.tid` is too broad for a Claude API federation rule, the Workload Identity Federation record that decides which Microsoft Entra tokens Anthropic exchanges for access tokens.

```json
"match": {
  "audience": "<APP_ID>",
  "claims": { "tid": "<TENANT_ID>" }
}
```

Neither value belongs to one workload, since any identity in the tenant may request a token for the registered audience. As written, this rule authorizes every managed identity and service principal in the tenant. It needs an `oid` match, or a client ID match on `azp` (v2.0 tokens) or `appid` (v1.0 tokens).